**We rotated an encryption key and broke writes to the Sealed Safety Data bucket. Claude calls are still going through, though. Is that expected, and will it last?**

It's expected, and it's temporary. In Enterprise Frontier Safeguards (EFS), currently in beta, Sealed Safety Data is the encrypted record of prompts, responses, and model reasoning that Anthropic writes to your bucket. When that bucket can't be written, requests to the workspace keep working during a grace period of up to 24 hours. Once it ends, Anthropic might refuse them. The window is the same on Amazon S3 and on Google Cloud Storage. Note the wording "up to": 24 hours is the ceiling. Let your Anthropic account team know now, because undelivered data is eventually deleted.